Several teams or namespaces sharing one production EKS cluster do not each need their own identity provider registration to reach the Claude API. Differences of team, namespace, or permission level are handled by adding federation rules, because many rules can attach to the same registration. A different environment, such as a staging cluster or GitHub Actions, typically does get a registration of its own. In Anthropic's Workload Identity Federation, that per-environment registration is the federation issuer.